**Q: How long do the middle parts of the product-legal setup interview take?**

The cold-start-interview skill, which is the first-run setup for the product-legal plugin in Anthropic's claude-for-legal GitHub repository, gives each part a short time allotment. Part 2, on the review process, gets 3-4 minutes. Part 3, on marketing and claims, gets 1-2 minutes. Part 4, on seed documents (your own past launch reviews, which Claude reads to learn what you block and what you wave through), gets 3-4 minutes. You start the interview with this command:

```
/product-legal:cold-start-interview
```